Lena manages workstations for a game studio that uses standard Claude Desktop. She turned on **Block other accounts after a member signs in**, then found a programmer running the app against an inference provider he had configured himself, and another using the Claude API account sign-in.

The block doesn't stop either route. To close both on devices that use standard Claude Desktop, Lena sets `deploymentMode` to `1p` in a managed profile, which keeps the device on standard Claude Desktop and makes the app ignore the Enterprise Admin Console. Versions before 4.16336.0 also need `disableDeploymentModeChooser`. The block doesn't apply on devices with such a profile, so she sets `forceLoginOrgUUID` to the studio's organization ID in the same profile to keep sign-in limited to the studio.